**Labeling a session with its S3 input, then staging it yourself**

Making `data.csv` from an S3 bucket available in a self-hosted sandbox takes two separate actions in Claude Managed Agents (beta). One is copying the file into the working directory, which belongs to your launch code, since Anthropic won't mount it. The other happens earlier: the session is created with the path attached, so the launch code can look it up. In the Python SDK, that earlier action is a `client.beta.sessions.create` call with `metadata`:

```python
session = client.beta.sessions.create(
    agent=agent.id,
    environment_id=environment.id,
    metadata={"input_file": "s3://my-bucket/data.csv"},
)
```